Deleting a Bundle target, the attachment that links a Claude Tag Bundle to a Slack channel or workspace, triggers a notice: Claude Tag tells the sessions already running there that their access changed. The notice isn't a guarantee of a full reset, because those sessions might keep the Bundle's plugins and instructions. A Bundle is a named set of access with optional instructions for Claude, managed through the Claude Tag API (beta, Claude Enterprise organizations only).